`$client->beta->messages->toolRunner(...)` creates the PHP SDK's tool runner, a beta helper that sends Claude API requests and executes the tools Claude calls. It takes named parameters in camelCase: `maxTokens`, `messages`, `model`, `tools` and `maxIterations`, the last of which bounds the loop. The same camelCase spelling applies later, both to keys passed to `setMessagesParams()` and to keys read from `getParams()`.

```php
$runner = $client->beta->messages->toolRunner(
    maxTokens: 1024,
    messages: [
        ['role' => 'user', 'content' => 'Give a detailed weather report for every major US city.'],
    ],
    model: Model::CLAUDE_OPUS_5_6,
    tools: [$getWeather],
    maxIterations: 10,
);
```